**Q: I don't have Apollo connected. I'm guessing the lead-finder skill in Anthropic's Small Business plugin can't build me a prospect list without it?**

It can. The lead-finder skill, part of the Small Business plugin in the anthropics/knowledge-work-plugins repository, has two paths for sourcing look-alike companies, meaning companies that match the profile of customer you want. Apollo, a data provider, is the primary path and is used when it is connected. When it isn't, Claude turns to web research instead. The skill's sourcing guide is explicit that neither route is a placeholder: "Both produce a real list." Without Apollo you get a list built from places such as association directories, business registries and company websites.